Ten, eleven and thirteen are the counts of Claude models that accept `status: "running"` tool results across the three AWS offerings. The ten belong to Amazon Bedrock and the eleven to Claude Platform on AWS. The thirteen are on Amazon Bedrock (bedrock-runtime), where the feature works with InvokeModel, doesn't work with Converse, and is absent from AWS GovCloud. A model listed on one offering may be missing from another: Claude Mythos 5, for instance, appears only on Amazon Bedrock among the three. The feature being counted is async tools on the Messages API.